**Q: I assume FutureHouse's agents hand over a conclusion and a reference list, and I just have to trust it. Correct?**

No. Researchers using FutureHouse's Claude-powered platform can see why specific citations were chosen and can see the reasoning behind the conclusions. Anthropic's case study on FutureHouse says this creates the provenance that scientific work demands, that is, a visible trail showing where a conclusion came from. It also says the explanations let scientists make informed decisions about experimental paths. Skarlinski of FutureHouse described the design in these words: "Our agents function like next-generation search tools that not only process vast amounts of data but also explain their reasoning."